**Does my cluster need upgrading before the sandboxes move?**

Migrating self-hosted Claude Managed Agents sandboxes begins with GKE serving the old and new Agent Sandbox APIs, `v1alpha1` and `v1beta1`, side by side. A cluster below 1.36.3-gke.1767000 serves `v1alpha1`, so it has to be upgraded, either to exactly that version or to a newer 1.36 patch. Decide carefully if you're on 1.35, since going back there is impossible afterwards and rollback to release 0.16.0 or older requires it. This conditional upgrade is step 1 of the move, "Get GKE to serve both APIs."